**Could someone walk me through a complete "commit the lockfile" step for `ant apply` on GitHub Actions? Especially why there's a rebase in it.**

This step saves `claude-lock.json`, where the `ant` CLI records the Claude API resources it manages:

```yaml
- name: Commit the lockfile
  if: always()
  run: |
    git diff --quiet claude-lock.json && exit 0
    git config user.name "github-actions[bot]"
    git config user.email "github-actions[bot]@users.noreply.github.com"
    git commit -am "Update claude-lock.json [skip ci]"
    git pull --rebase
    git push
```

`if: always()` keeps the step running after a partial apply, which still records what it created. The `git diff` line exits early when the lockfile is unchanged. As for `git pull --rebase`, someone can merge to `main` while the apply is in progress, and a plain push would then be rejected. The step only handles a lockfile that Git already tracks.